Before a new Tres Finance customer's balances can be cross-checked against DeBank, those balances have to be collected, and before they can be collected the wallets have to be registered. The TRES Finance plugin for Claude Code assigns one skill to each stage. Registration comes first, through `tres-wallets-upload`, and the DeBank comparison comes last, through `tres-asset-balance-validation`. In between, Tres must run a commit to fetch the on-chain state, and that second onboarding step belongs to `tres-data-collection-commit`.